# MCP Core Primitives working group

Core Primitives is an active Model Context Protocol (MCP) working group. It concentrates on tool result shape, stability, and audience, and this work falls under the Improved Primitives area of the MCP roadmap. Kurtis Van Gent (GitHub `kurtisvg`) and David Soria Parra (`dsp-ant`) are its leads, and its Discord channel is `#core-primitives-wg`.